**Q: I administer Claude Code for our company with an exclusive `managed-mcp.json`. Developers say `claude --chrome` gets blocked. Can we keep both?**

You can, with the `allowClaudeInChromeWithManagedMcp` managed setting. Claude Code 2.1.282, released September 24, 2026, added it to let `claude --chrome`, which starts Claude Code with Claude in Chrome, run alongside an exclusive `managed-mcp.json`, the administrator-controlled MCP configuration. It is a managed setting, so it belongs in the policy you deploy as an admin. The release also updated the error shown when Chrome is blocked so that it named `allowClaudeInChromeWithManagedMcp`, which gives developers on 2.1.282 or later the exact setting to ask you about.